The tips and tricks messages in Anthropic's Claude Code communications kit each stand alone, and the twenty have no required order. An admin can drip them into the `#claude-code` channel at one or two a week, or can pick the five that match the team's gaps. Whichever approach is used, the [bracketed placeholders] in a message, such as [file] or [module], have to be replaced before it is sent to Slack or Teams.